**Retrying a Claude Code shell command after an MCP sleep timeout**

From the shell, recovering from an MCP (Model Context Protocol) server timeout caused by sleep or a clock change means repeating whichever command hit it: `claude -p`, `claude mcp list`, or `claude mcp get`. The computer should stay awake for the whole attempt. One outcome requires patience, a 15-minute wait followed by another run of the command. That case is recognizable because the server's failure message opens with `Skipping connection (recent failure cached`.